Regenerating a missing chart isn't necessary just because Claude saved it to the wrong directory in the code execution sandbox. Say it ended up at `/tmp/chart.png` and the Claude API response listed no `file_id`. The image is still in the container, so a follow-up request against that same unexpired container can have Claude run:

```bash
cp /tmp/chart.png "$OUTPUT_DIR/" && ls "$OUTPUT_DIR"
```

The copy lands in `$OUTPUT_DIR`, the directory that gets captured, and is returned. The technique is container reuse: passing the previous response's container `id` in the `container` request parameter.